**Finding the specific code behind a failed skill lookup**

An application that needs to tell `organization_on_hold` apart from `claude_code_key_creator_not_member` cannot use the HTTP status, because the Claude API returns 400 for both when a skill is retrieved through Get Skill (`GET /v1/skills/{skill_id}`). The distinguishing value is in the response body. The application reads the `error` object, then its `details`, then the code, along the path `error.details.error_code`.